The **Errors** tab of Claude Code's `/plugin` manager is where you review plugin load errors, including those from `--plugin-url`, the flag that fetches a plugin's `.zip` archive at startup. If Claude Code can't fetch the archive, or the archive is invalid, the session still starts, but without the plugin. The failure is recorded as a plugin load error that appears in that tab.